**Comparison: What AI does and what people do in three retail pilots**

Anthropic's Enterprise AI Transformation Guide for Retail recommends three pilot projects for rapid value: demand forecasting and inventory optimization, AI-powered customer service and support, and AI-powered content generation and marketing optimization. Each pilot gives AI systems a defined set of tasks and keeps a specific role for people.

| Pilot | Work done by the AI system | Role of people |
|---|---|---|
| Demand forecasting and inventory optimization | Analyzes sales patterns, seasonality, trends and external factors. Recommends forecasts by SKU (stock-keeping unit), store and region, replenishment timing and quantities, markdown optimization, new product forecasts and seasonal plans. | Buyers and planners review recommendations before action. |
| Customer service and support | Virtual assistants answer routine inquiries about order tracking and status, product information and sizing, store locations and inventory availability, return policies and initiation, account management and gift cards. | Complex issues route to human agents. |
| Content generation and marketing optimization | Produces e-commerce product descriptions, category landing pages optimized for SEO (search engine optimization), email campaigns and subject line variations, social media posts, and descriptions for every color/size combination. | Human review occurs before publishing. |

The human role takes two shapes. In the forecasting and content pilots, people check the output before it takes effect, whether that output is an inventory recommendation or a piece of copy. In the customer service pilot, the work is divided by difficulty: the assistant handles routine questions, and human agents receive the complex ones.